Mei leads a team whose repository holds login code, and she considers it sensitive enough that every proposed change should be examined for vulnerabilities, including later commits to the same pull request.

Security-Focused PR Reviews, one of the workflows in the Claude Code Action solutions guide, is intended for deep security analysis of sensitive repositories. It triggers on `pull_request` with the types `opened` and `synchronize` (new commits), and it sets four permissions:

```yaml
name: Security Review
on:
  pull_request:
    types: [opened, synchronize]

jobs:
  security:
    runs-on: ubuntu-latest
    permissions:
      contents: read
      pull-requests: write
      security-events: write
      id-token: write
```

Repository contents are read-only in this job. If Mei wants visual progress tracking during the reviews, she can add `track_progress: true` to the inputs of the `anthropics/claude-code-action@v1` step. That setting is optional and appears commented out in the example.